`textDelta.Text` holds a fragment of streamed text in Claude's C# SDK, and reaching it takes two checks on each event from the beta tool runner's `runner.Streaming()` sequence. First, `streamEvent.TryPickContentBlockDelta(out var deltaEvent)` tests whether the event is a content block delta. Second, `deltaEvent.Delta.TryPickText(out var textDelta)` tests whether that delta is text. Joining them with `&&` means the body runs only when both succeed.

```csharp
await foreach (var stream in runner.Streaming())
{
    await foreach (var streamEvent in stream)
    {
        if (
            streamEvent.TryPickContentBlockDelta(out var deltaEvent)
            && deltaEvent.Delta.TryPickText(out var textDelta)
        )
        {
            Console.Write(textDelta.Text);
        }
    }
    Console.WriteLine();
}
```